Heavy total traffic doesn't guarantee reuse in Claude prompt caching, because requests only share an entry when their prefixes match exactly. A system prompt that names the current user or session leaves no cross-user sharing. One that grows or shrinks with feature settings exists in as many variants as there are setting combinations, and each variant is its own prefix. In Python code for the Claude API, the patterns to look for are an f-string that inserts a session or user ID and `if flag: system += ...`.